A customer-managed encryption key (CMEK) is created in an organization's own AWS KMS, Google Cloud KMS, or Azure Key Vault, and Anthropic uses it to encrypt certain data that Claude stores at rest. Deleting the key has a consequence that Anthropic can't undo. If the key is deleted, Anthropic can't recover the data that it protects.